To have a Claude Code plugin format files each time Claude writes or edits one, start with the script: place it in the plugin at `scripts/format.sh` and mark it executable. Then connect it to the `Write` and `Edit` tools with a `command` hook on the `PostToolUse` event, declared in the plugin's `hooks/hooks.json`:

```json
{"hooks": {"PostToolUse": [{"matcher": "Write|Edit", "hooks": [{"type": "command", "command": "\"${CLAUDE_PLUGIN_ROOT}/scripts/format.sh\""}]}]}}
```

The escaped double quotes keep the expanded plugin path a single shell word.